Low effort on cached Sonnet performed worse than medium effort without reliably saving money in the Claude Cookbook notebook "Cost Optimization on the Claude API" (August 9, 2026). On the ten-claim insurance eval, with prompt caching on, the low setting passed 9/10 at $484 per 10,000 tasks in one trial and 8/10 at $519 in the other. Medium effort passed 10/10 in both trials at $494 to $500, so one low-effort trial was both pricier and less accurate.